Before a board meeting, a head of reward at a logistics company expects the question he always gets: where do these market pay figures come from? He is considering Ravio, which is listed in the Claude marketplace, and wants to know how its numbers are built.

Ravio's listing gives its own answer. It says that Ravio provides People and Reward teams with trusted compensation benchmarks, meaning reference figures for market pay, and that these are built from live employee records. Those records, according to the listing, are synced directly from companies' own HR systems, and there is "a transparent methodology behind every insight." These are Ravio's claims about its product, so he can present them to the board as the vendor's description of the data that the Ravio MCP connects to Claude.